**`prompt_id` and the recorded split**

`prompt_id` is the field that identifies each case in `baseline/results.jsonl`, the results of running an unmodified Claude-powered app on an eval. When hill-climbing, the IDs of the data split are written to `_state.json` exactly as that field shows them. A runner that sanitizes ids for use in file paths keys its rows on the sanitized form, so that is the form to copy. The split is fixed once and is not changed afterward.